# How to require approval for one custom tool (Claude Agent SDK, TypeScript)

In the Claude Agent SDK, `allowedTools` pre-approves the tools it lists, apart from calls that no allow rule approves, and calls to unlisted tools go through the permission flow. To make one custom tool's calls reach your `canUseTool` callback even though the tool is listed, give it a `permission_policy`. The field exists only in TypeScript and needs Agent SDK v0.3.301 or later.

1. Build the in-process MCP server with `createSdkMcpServer()`.
2. Spread the config object it returns and add a `tools` array holding the policy. The entry does not belong in the `tools` option passed into the function.
3. Supply `canUseTool`.

```typescript
import { query, tool, createSdkMcpServer } from "@anthropic-ai/claude-agent-sdk";
import { z } from "zod";

const getTemperature = tool(
  "get_temperature",
  "Get the current temperature at a location",
  { latitude: z.number(), longitude: z.number() },
  async (args) => ({ content: [{ type: "text", text: `...` }] })
);
const weatherServer = createSdkMcpServer({
  name: "weather",
  version: "1.0.0",
  tools: [getTemperature]
});

for await (const message of query({
  prompt: "What's the temperature in San Francisco?",
  options: {
    mcpServers: {
      weather: {
        ...weatherServer,
        tools: [{ name: "get_temperature", permission_policy: "always_ask" as const }]
      }
    },
    allowedTools: ["mcp__weather__get_temperature"],
    permissionMode: "default",
    canUseTool: async (toolName, input) => {
      console.log(`Approval requested for ${toolName}`);
      return { behavior: "allow", updatedInput: input };
    }
  }
})) {
  if (message.type === "result" && message.subtype === "success") {
    console.log(message.result);
  }
}
```

The script prints `Approval requested for mcp__weather__get_temperature`, because the callback receives the fully qualified name, and returning `behavior: "allow"` approves the call. With `always_ask`, `allowedTools` stops approving that tool. The value `always_deny` blocks Claude's calls to it instead. In `auto` or `plan` permission mode, also set `destructiveHint: true` explicitly in the tool's annotations, or the auto mode classifier can approve some calls.